**Q: When Claude Code runs a Bash command in the sandbox, could that command tamper with the file holding its own output?**

Claude Code 2.1.251, released August 28, 2026, addressed this. It changed how Bash command output files are created and how they are read back when commands run in the sandbox, so that a sandboxed command could not redirect or replace those files. The change was about commands running in the sandbox. If you depend on this protection, run `claude --version` and confirm that you have 2.1.251 or later.